**My JWT already identifies my app. Can I leave `client_id` out of the Claude Platform OAuth token request?**

No, `client_id` stays required even when you authenticate with a client assertion, the JWT that your identity provider issues for your back end. In Claude Platform OAuth (beta), each `POST` to the pushed authorization request (PAR), token and revocation endpoints that uses an assertion needs three body parameters. With placeholder values for the ID and the JWT, they look like this:

```json
{
  "client_id": "YOUR_CLIENT_ID",
  "client_assertion_type": "urn:ietf:params:oauth:client-assertion-type:jwt-bearer",
  "client_assertion": "JWT_FROM_YOUR_IDENTITY_PROVIDER"
}
```

The `client_assertion_type` value is fixed, so copy it exactly. Send the three alongside the parameters that the particular request needs, such as `grant_type` at the token endpoint.